**Which requests keep billing customers after an account swap**

If held customer access tokens and the back end's old credential both stop billing customers, while a newly selected account's credential still bills them, the Linked billing app is showing the effect of a changed operator service account. The old credential and tokens stop shortly after the swap. The new account's ability to bill has one condition in this Claude Platform OAuth beta feature: turning off operator-only authentication lets only customers' own access tokens bill, so the new account's own credential works only if that setting was not turned off.